**Q: We manage big ad budgets, so I'm curious: what results has Advolve's automated system produced, and how fast?**

Anthropic's guide "Building effective AI agents" gives figures for Advolve's Claude-powered system, which manages ads across platforms. It reports a 90% reduction in operational work time and a 15% increase in customer return on ad spend, abbreviated ROAS. On speed, the guide says Advolve's platform reached "human-level ROAS when managing multi-million dollar budgets in under 30 days." That last result is described for major enterprise clients managing ad budgets exceeding $100M, so it concerns very large accounts.